**Briefing: MCP and Claude as of July 28, 2026**

**What happened.** Anthropic announced on July 28, 2026 that MCP 2026-07-28 was live. It is the fifth spec release of the Model Context Protocol (MCP). The release gave MCP a stateless core, hardened its authorization and graduated official extensions. At the time of the announcement, support was still being rolled out across Claude products.

**Adoption of the protocol.** By Anthropic's figures, MCP had recently passed 400M monthly SDK downloads, a 4x increase that year. The company described MCP as having become the industry standard for connecting AI agents to applications.

**Adoption within Claude.** Claude's connectors directory listed over 950 MCP servers on that date, and Anthropic said they were used by millions of people every day.

**What Anthropic shipped in 2026.** Alongside support in Claude for new protocol extensions, the company released features meant to make MCP easier to build on and deploy. It named four items: MCP Apps, enterprise-managed auth, observability for developers building connectors, and MCP tunnels, the last of which was in research preview.

**What Anthropic expected.** The company said the stateless core, standardized extensions and hardened auth would help developers bring more applications to Claude, with an end-user experience that is lower-friction and more consistent. It also stated that it would keep investing in MCP as an open standard alongside the community, and in the Claude features that make MCP more accessible and effective in production.